Does a Business Associate Agreement (BAA) with a cloud provider allow protected health information (PHI) in Claude traffic that uses customer-controlled retention storage on Amazon Bedrock? It does not. PHI is barred from that traffic whether or not such an agreement exists. A company whose BAA is with Anthropic faces a broader limit, because its organization currently cannot get the program on Bedrock at all. Both rules belong to Enterprise Frontier Safeguards (EFS).